**Three channels between a client and a Claude Managed Agents session with async tools**

When a session is created with async tools, the agent goes on working while calls are open. The client's dealings with such a session use three channels, each with its own rule.

**The event stream** carries tool calls to the client as they come. It is not permanent: it can drop, and the server can end it. Either way the client opens it again, and keeps doing so until the turn is over.

**The session's history** fills the gaps. Events that occurred while no stream was open are recovered by reading the history after a reconnect. Listing events has a second use for integrations built on webhooks. A waiting call might never trigger the `session.status_idled` webhook, so such an integration either holds a stream open or lists the events of `running` sessions too. With neither, it can miss a call that needs an answer.

**`events.send`** carries everything in the other direction: confirmations, custom tool results and the user's messages. In the Python SDK the call is `client.beta.sessions.events.send(session.id, events=[reply])`. A chat client gathers the user's input apart from the loop that reads the stream and sends each message immediately, whether or not calls are still open.

Consider a research assistant in the middle of a slow custom data export. The user types a correction, and it is sent straight away. The network then fails. The client reconnects, reads the history, finds a tool call marked `ask` that it had missed, and allows or denies it while the export continues.